An engineer at a managed services provider looks after Zoom for several client organizations set up as sub accounts. She wants one app that can both inspect and change the API Connectors belonging to those clients.

The classic OAuth scope for this is `apiconnector:master`, one of the Conference Room Connector (CRC) scopes in the Zoom plugin's `classic-scopes.md` (anthropics/knowledge-work-plugins). It allows an app to view and manage a sub account's API Connector information. Seven APIs come with it: List API Connectors, Get an API Connector, Create an API Connector, Update an API Connector, Delete an API Connector, Get an API Connector's private key and Update an API Connector's private key. Viewing and managing are both in that list, so she requests `apiconnector:master` for the sub account work.